**Q: The stress-test step in the Claude Code Migration Kit translates files twice and then throws both versions away. Why pay for that? Can't I keep the better one?**

Under `prompts/03-stress-test.md`, nothing translated in this step ships, and the only output that survives is rule changes. The prompt has Claude use a workflow to try the rulebook, which has not yet met real code, on a few real files (the `[3]` placeholder) before any fan-out, the large-scale translation that follows. It acknowledges that producing and discarding two translations is the cost. Its justification is an earlier run: Run 1's bakeoff, the comparison of the two translations, caught a "both-wrong" bug that would have replicated across the entire fan-out.